**The Claude Tag API says one of my plugin IDs "is not available to the organization". Which one, and what do I check?**

Look in `error.details.plugin_ids`. You hit `plugin_not_available`, a status `400` error that the Claude Tag API (beta, Claude Enterprise organizations only) returns when a request adding a plugin to a Bundle includes an ID that names no plugin you can add:

```text
plugin_ids: names a Plugin that is not available to the organization
```

Take each ID listed in that detail field and check it against the conditions for adding plugins. Timing can also be the cause. When the error shows up right after you upload the plugin, wait until the plugin's content scan finishes and then retry the request.